Three terminal windows are open on Marcus's screen, each running Claude Code on a different part of a warehouse inventory rewrite: the database layer, the API and the tests. Whenever one of them changes a function signature, he copies the news into the other two by hand.

Agent teams in Claude Code address this relaying. An agent team is a group of multiple independent Claude Code sessions, called teammates, coordinated by a team lead. Teammates send messages to each other, so the API teammate can hear about a database change without Marcus carrying it across. He also isn't limited to talking to the lead: he can interact with any teammate directly.

Agent teams are experimental and disabled by default, so Marcus has to enable them before he can run a team.